**go-spiffe question: what's the smallest function that gets a JWT-SVID Anthropic will take?**

Open a JWT source on the SPIFFE Workload API, then wrap the fetch in a `func(ctx context.Context) (string, error)`. A JWT-SVID is the signed JWT that carries your workload's SPIFFE identity. Request it for the audience `https://api.anthropic.com` and return `svid.Marshal()`. The imports are `github.com/spiffe/go-spiffe/v2/workloadapi` and `github.com/spiffe/go-spiffe/v2/svid/jwtsvid`.

```go
ctx := context.Background()
source, err := workloadapi.NewJWTSource(ctx)
if err != nil {
	panic(err)
}
defer source.Close()

fetchJWTSVID := func(ctx context.Context) (string, error) {
	svid, err := source.FetchJWTSVID(ctx, jwtsvid.Params{Audience: "https://api.anthropic.com"})
	if err != nil {
		return "", err
	}
	return svid.Marshal(), nil
}
```

That function is a token provider for Workload Identity Federation in the Anthropic Go SDK, which accepts it through `option.WithFederationTokenProvider`. With it, your Go workload authenticates to the Claude API without spiffe-helper, the tool that otherwise keeps the token in a file.